**Q: Before I enable "Block nonessential services" in Claude Desktop on 3P: will it kill artifacts, Excel previews and spellcheck?**

It limits them without removing all of them. With `disableNonessentialServices` on (boolean, default `false`, since version 1.2581.0) in a third-party (3P) deployment of Claude Desktop:

- Artifacts still render locally, but without online videos.
- Excel files in the Code tab preview only through Claude's workspace, which is the local VM.
- Spellcheck underlines are off on Linux.

Windows has an exception that the key does not block: it still downloads a dictionary for a language it cannot check natively.